How much more a developer will pay per task for a faster Claude application falls into three standard levels. Holding the total at or under the current figure is "No extra cost", which is the default. Letting the total rise to no more than twice the current figure is "Up to double today's cost". Putting latency first regardless of what each task costs is "No cost limit". These are the options that the `/claude-api latency-optimize` workflow presents when it asks about cost.